When a small business owner has let a quarterly estimated tax deadline go by unpaid, three things need to happen: the missed payment gets named, the catch-up figure is displayed apart from the figure for payments going forward, and the question of penalties is handed to the accountant. This is the sequence that Claude is instructed to follow by tax-season-organizer, a skill in Anthropic's small-business plugin whose reference material covers quarterly estimated tax calculations.